# Code Review: Changes to an `account-intelligence/` Breakout

**Context.** A participant from sales ops is doing the `account-intelligence/` breakout in Anthropic's Agent SDK workshop. This exercise assembles an agent for pre-renewal account review and churn risk detection, and it suits people in sales ops, revenue or account management. The participant asked for feedback on these changes:

```
account-intelligence/
├── config.py    (modified)
├── run.py       (modified)
├── README.md
└── data/        (files copied in from another breakout)
```

**Comment on `run.py`: please revert.** This Python file is the breakout's entry point, and it should not be touched. Every breakout has these same four items and runs on the common framework in `_shared/`.

**Comment on `config.py`: approved.** Component picks and the system prompt belong here, and this is the file you are meant to edit. After a change, run the breakout by name:

```
./workshop breakout <name>
```

Editing `config.py` and running that command make up the entire working loop.

**Comment on `data/`: fine if intentional.** The folder holds the mock JSON that the tools read from. Copying another breakout's `data/` into yours is a scenario swap, one of the workshop's suggestions for people who finish early. Its purpose is to check whether your prompt still holds up, so note how the agent does on the new data.

**Suggested follow-up.** Try the other stress test as well. Attempt to get a wrong answer out of the agent, then identify the prompt change that would have stopped it. The breakout's `README.md` lists the scenario, test prompts and things to try.